A private equity associate keeps deal data in the top part of a sheet and personal notes further down. He wants only the deal data tidied, and he would like to know how Claude decides which cells to look at.

The first step of the clean-data-xls skill, called Scope, answers this. The skill, found in the financial-analysis plugin of Anthropic's anthropics/financial-services repository, tells Claude to use the range the user gives, such as `A1:F200`. When no range is given, Claude is told to take the full used range of the active sheet. The associate should therefore name his range, since otherwise his notes would fall inside the scope.

In the same step, the skill has Claude profile each column. Profiling means detecting the column's dominant type, which is text, number or date, and identifying the outliers.